**Count the long gaps before choosing a cache lifetime**

The share of turns that come after a long wait decides which cache lifetime is cheaper. In Anthropic's triage of 20 issues on Claude Sonnet 5.5, the shorter lifetime was 54% more expensive once one turn in ten was delayed. At one in twenty its 5% average premium could not be told apart from noise between runs, and with no delays it saved 19% on average. The two options compared were the 5-minute and 1-hour prompt cache durations of the Claude Messages API.